# Worked example: a missing sleep chart in Claude for Android

Dana asks Claude for Android, "Show me my sleep trends," and gets little data back. Claude reads health data through Health Connect, Android's centralized platform that gathers information from fitness apps and wearables. The integration is in beta, and Claude can read entries but can't write or modify them. Dana works through five checks.

**Eligibility.** Health features require a Pro, Max, or Ultra plan, a location in the US, and Android 14 or later. Dana has Max, is in the US, and runs Android 14, so all three conditions hold.

**Profile.** Health Connect isn't supported when using work profiles on Android devices. Dana isn't using a work profile, which rules this out.

**Connections.** Health Connect must be installed, and fitness apps have to be connected to it. Dana confirms that her sleep-tracking app is connected.

**Permissions.** She opens Settings > Apps > Health Connect > App permissions > Claude and finds that she shared activity data but not sleep. She grants access to sleep and repeats the question.

**History.** Claude now has sleep data, but only a few nights of it. Dana started using Health Connect recently, and in that situation there may not be enough historical data for trend analysis.

Later she notices that another data type she wanted is empty. Some data types require a compatible wearable device, such as a Fitbit or Samsung Galaxy Watch, so her next question is whether the missing metric depends on a device she doesn't own.